The two arguments of `BetaRunnableTool.of`, from `com.anthropic.helpers.BetaRunnableTool` in the Claude API's Java SDK, are an input class and a lambda. Together they form one tool for the SDK's tool runner, a beta helper that executes tools whenever Claude calls them. The SDK parses Claude's arguments into an instance of the class and passes that object to the lambda, so the code reads typed fields directly. Below, `GetWeather` has the public fields `location` and `unit`, and `weatherService` is an application object.

```java
BetaRunnableTool getWeather = BetaRunnableTool.of(
    GetWeather.class,
    input -> BetaToolResultBlockParam.Content.ofString(
        weatherService.currentWeather(input.location, input.unit)));
```